`agentmail-cli` is the component of the AgentMail plugin that operates AgentMail from a shell with the official CLI (command-line interface). According to the plugin's Claude marketplace listing, it is to be used when the user wants commands for listing or creating inboxes, reading or searching mail, sending or replying, or managing drafts.